Fallback credit retry logic in the Python SDK takes only a few lines. Fallback credit is the Claude Messages API beta that discounts a retry on another model. Here `send(model, messages, token)` wraps `client.beta.messages.create`, passing `betas=["fallback-credit-2026-07-01"]` and `fallback_credit_token=token or anthropic.omit`. The code calls `claude-opus-5-5`, tests `stop_details` for a refusal, retries on `claude-opus-4-8` with the token, and prints the final response's model.

```python
response = send("claude-opus-5-5", messages)
details = response.stop_details
if details and details.type == "refusal":
    token = details.fallback_credit_token
    response = send("claude-opus-4-8", messages, token)
print(response.model)
```